**Q: Can the Claude Tag API fetch one channel when all I have is Slack's `C…` ID? And should my paging helper wrap that call?**

It can. Add `slack_channel_id` to the channel list request, as in this Python call:

```python
channels = client.beta.organization.claude_tag.slack_channels.list(
    slack_workspace_id="T01ABCD2EFG",
    slack_channel_id="C01ABCD2EFG",
)
```

The parameter is `slackChannelId` in Java, `slackChannelID` in PHP, and `SlackChannelID` in C# and Go. As a query parameter it takes Slack's own ID.

Skip the paging helper, because this form of the request looks up one channel and doesn't page. It ignores a cursor and any valid `limit`, and the response has no cursor. The API is in beta and limited to Claude Enterprise organizations.